**Q: I always send Claude the full-size photo because I assumed an image costs the same no matter its dimensions. Is that right?**

No. On the Claude API, a larger image costs more tokens and takes longer to process. Resize each image to the resolution the task needs before sending it.

This is one part of trimming a prompt, which means cutting input the task doesn't use. The other part applies to text: remove the portions of the prompt that play no role in the task. Fewer input tokens leave the model less to process before it starts responding. Trimming can also add an extra call or more tokens downstream, so compare the trimmed and untrimmed versions on your eval before you settle on an image size or a shorter prompt.